Staring at an empty string, a data analyst named Wei Ling realizes she has never written instructions for an agent before. She chose the Freeform breakout in Anthropic's agent-sdk-workshop repository because she has her own use case, and Freeform requires writing the system prompt, the text that instructs the agent, from scratch. She is about to search the web for examples.

Useful examples are already in the repository. The workshop's other breakouts are pre-configured exercises with tools selected, a prompt written and mock data supplied. Their configs are worth mining for patterns, and their system prompts especially so.

Wei Ling reads a few of those configs and notes patterns that suit her agent. She then writes a three-sentence prompt in the Freeform `config.py`, uncomments one tool category and runs `./workshop breakout freeform` from the repo root.